To make more than one tool available to Claude in the same conversation, put every tool's JSON schema, the definition of its parameters and their types, into one array. The Python reminder project in the Claude Academy course "Claude with Amazon Bedrock" does so for its current-time, date-arithmetic and reminder tools:

```python
tools=[get_current_datetime_schema, add_duration_to_datetime_schema, set_reminder_schema]
```

This `tools` argument is handed to the project's `chat` function, and the place where that happens is the function named `run_conversation`.